A warehouse supervisor at a regional charity signs timesheets every other Friday and keeps seeing the same three drivers logging extra hours. She wants to know whether another organization has fixed this. Montgomery County Food Bank in Texas offers a comparable case. According to Anthropic's customer case study, the food bank cut biweekly driver and warehouse associate overtime from 99 hours to 11. Overtime had built up because the food bank accepted every delivery time requested by its 96 partner agencies. Claude analyzed routing and shift patterns, which led the food bank to stagger start times so overtime no longer fell on the same few drivers. President and CEO Scott Burns credited the drop in large part to the shift analysis Claude supported. The case study calls fleet and operations costs the clearest measure of Claude's effect so far.